Four kinds of return can come from moving legacy code to modern languages, frameworks and architectures: faster and larger-scale development, lower risk, better preservation of knowledge, and financial gains. These benefits build on themselves as time passes, whereas the expense of modernizing often arrives early and is easy to see. That contrast between upfront, visible spending and compounding returns is the argument Anthropic makes in its Code Modernization Playbook.